**`/fork` and the prompt cache in Claude Code**

`/fork` creates a new background session from a Claude Code conversation. Version 2.1.257 (September 1, 2026) improved it so that the new session kept the original conversation's prompt cache. The reason was a change in delivery: the fork's worktree briefing now arrived as a message, where it had previously been a change to the system prompt.